A consultant has just received a Windows laptop with an ARM processor. She wants a native build of Claude Code, and she wants to sign in, check her sign-in state and sign out straight from the command line.

Claude Code 2.1.41 covered both wishes. It added native binary support for Windows ARM64 (win32-arm64), and it added three CLI subcommands for authentication:

```bash
claude auth login
claude auth status
claude auth logout
```

She logs in with the first, checks her status with the second and logs out with the third.

One more change in 2.1.41 may affect her: the release added a guard against launching Claude Code inside another Claude Code session.